An engineer at a video-editing startup wants her assistant to keep talking with users during renders that last minutes, and she needs to decide which models to offer in a settings menu. Her app calls the Claude API directly.

The relevant feature is async tools on the Messages API: the app tells Claude a call is still running with a `tool_result` whose `status` is `"running"`, then sends the output when the render finishes. On the Claude API, 14 models support it:

- Claude Fable 5.2, Claude Fable 5.1, Claude Fable 5
- Claude Mythos 5.2, Claude Mythos 5.1, Claude Mythos 5
- Claude Opus 5.6, Claude Opus 5.5, Claude Opus 5, Claude Opus 4.8
- Claude Sonnet 5.6, Claude Sonnet 5.5, Claude Sonnet 5
- Claude Haiku 5.5

Her menu can include any of these for the render assistant.